Moving a 1,500-token prompt between Claude models can change whether it gets cached. It passes the 1,024-token threshold of Claude Sonnet 4.6, Sonnet 5, Opus 4.8 and Opus 4.1 (retired on Anthropic-operated platforms). It falls short of the 2,048 tokens that Claude Opus 4.7 and Claude Mythos Preview require, and of the 4,096 tokens for Claude Haiku 4.5, Opus 4.6 and Opus 4.5 (deprecated on Anthropic-operated platforms). Prompt caching calls this per-model threshold the minimum cacheable prompt length.